A former engineering director is brought in by a growth investor to judge whether a logistics company's software can support a much larger customer base. He asks what ground his review should cover. The `dd-checklist` skill, included in the private-equity plugin of Anthropic's anthropics/financial-services repository, defines an IT / Technology due diligence workstream, which applies to tech-enabled businesses.

It lists six items: technology stack and architecture; technical debt assessment; cybersecurity posture; data privacy compliance, for which it names GDPR, CCPA and SOC2; product roadmap and R&D spend; and scalability assessment. His central question is the last of these, though the checklist places it alongside the other five. This workstream is separate from the skill's operational workstream, which has its own item for IT systems and infrastructure.